**Pull request description: give `my-service` a federated identity for the Claude API**

*Summary.* This change prepares our Cloud Run service for Workload Identity Federation. The service will present the Google-signed identity token of its attached service account and receive a short-lived Claude API access token. Anthropic validates tokens from `https://accounts.google.com` directly, using standard OpenID Connect (OIDC) discovery.

*Google Cloud change.* The deploy step attaches a dedicated account:

```bash
gcloud run deploy my-service \
  --service-account inference-worker@my-project.iam.gserviceaccount.com
```

Nothing else gets enabled, since any workload with an attached service account is issued identity tokens automatically. Cloud Functions, App Engine and Compute Engine also attach an account directly; our Google Kubernetes Engine workloads would use Workload Identity and an annotation.

*Application change.* From inside the workload, the service asks the metadata server for a token whenever it needs one, sending the header `Metadata-Flavor: Google`:

```text
GET http://metadata.google.internal/computeMetadata/v1/instance/service-accounts/default/identity?audience=https://api.anthropic.com&format=full
```

The CLI alternative is `gcloud auth print-identity-token --audiences="https://api.anthropic.com" --include-email`.

*What reviewers should compare against.* A decoded payload looks like this sample, with the numeric IDs shortened:

```json
{
  "iss": "https://accounts.google.com",
  "aud": "https://api.anthropic.com",
  "sub": "104892...",
  "azp": "104892...",
  "email": "inference-worker@my-project.iam.gserviceaccount.com",
  "email_verified": true,
  "exp": 1775527120
}
```

*Outside this pull request.* The exchange also requires registering the Google issuer with Anthropic and binding this Google service account to an Anthropic service account.